# Questions and answers about the Amadeus Travel Builder plugin

**Who makes it, and where is it listed?**
Amadeus makes the Amadeus Travel Builder plugin for Claude. On the Claude marketplace it appears in the Travel and APIs categories.

**What does its Verified tier mean?**
Verified is a developer tier. Plugins in that tier come from developers whose identity Anthropic has verified, and Amadeus Travel Builder carries the label.

**Can an app built with it show prices from several airlines at once?**
The `flight-search` component is for writing application code that calls the Amadeus Travel Builder APIs to search flights. One call returns priced offers from multiple airlines.

**Which trip types does flight search cover?**
One-way, return and complex multi-city searches are all within the scope of `flight-search`.

**Does it cover tours as well as flights?**
Yes. Tours and activities are the job of `activity-search`, which is for writing code that calls the same APIs. It covers top activities at a destination and smart product recommendations, which can be filtered by criteria including traveler type, interests and price.

**How would an app find airports close to a location?**
Through `nearest-airports`. That component is for writing code that takes a geographic coordinate, given as latitude and longitude, and returns airports within a configurable radius, with ranking by relevance.

**How wide can that radius be?**
The limit is 500 km.